Twelve tools give Claude its read-only view of a field service company's tickets, equipment records, procedures and manuals. Three begin with read (`read_cited_page`, `read_sop`, `read_source_page`), two with search (`search_objects`, `search_service_knowledge`) and two with get (`get_motherboard_guide`, `get_object`). The remaining five are `count_linked`, `describe`, `list_objects`, `query_ontology` and `traverse_link`. Together they make up the tool list of the Motherboard connector in Claude's marketplace.